**Q: Do I have to send that `ce-plugins` beta header on Update Plugin calls? A colleague told me they fail without it.**

It is optional. The Update Plugin endpoint of the Plugins API (`POST /v1/organizations/plugins/{plugin_id}`, for Claude Enterprise organizations) accepts `anthropic-beta: ce-plugins-2026-09-01` but does not require it. The condition is that a request without the beta header must send the `anthropic-version` header, for example:

```bash
-H 'anthropic-version: 2026-10-21'
```

So a request needs at least one of the two. If your colleague dropped the beta header without sending `anthropic-version`, that request did not meet the requirement.